**Code review: rotating a vault credential in Claude Managed Agents (Ruby)**

The change under review updates a Slack credential after a token refresh. The credential is stored in a vault, the Managed Agents container for MCP server credentials, and the code uses the Ruby SDK's beta namespace.

Submitted:

```ruby
client.beta.vaults.credentials.update(
  vault.id,
  auth: {
    type: "mcp_oauth",
    access_token: "xoxp-new-...",
    expires_at: "2026-05-15T00:00:00Z",
    refresh_token: "xoxe-1-new-..."
  }
)
```

**Comment 1: wrong positional argument.** This copies the shape of `credentials.create`, where the vault ID comes first. For `credentials.update`, the first argument identifies the credential, and the vault moves to the keyword `vault_id:`.

**Comment 2: `refresh_token` is at the wrong level.** An `mcp_oauth` credential has `type`, `mcp_server_url`, `access_token` and `expires_at` directly under `auth`, along with a nested hash named `refresh`. The refresh token belongs in that nested hash. At creation it sits there with `token_endpoint` (such as `"https://slack.com/api/oauth.v2.access"`), `client_id`, `scope` (such as `"channels:read chat:write"`) and `token_endpoint_auth` (such as `{type: "client_secret_post", client_secret: "abc123..."}`).

Suggested replacement:

```ruby
client.beta.vaults.credentials.update(
  credential.id,
  vault_id: vault.id,
  auth: {
    type: "mcp_oauth",
    access_token: "xoxp-new-...",
    expires_at: "2026-05-15T00:00:00Z",
    refresh: {refresh_token: "xoxe-1-new-..."}
  }
)
```

**Comment 3: what this version sends.** The rotation repeats `type: "mcp_oauth"` and supplies three new values: the access token, its expiry timestamp and the refresh token. Here `credential` is the object returned when the credential was first added to the vault.